# How to check a Zoom Video SDK join flow on Linux

These steps follow the Video SDK Linux preflight runbook in the partner-built Zoom plugin, which is published in Anthropic's knowledge-work-plugins repository on GitHub.

**Step 1: Make sure the app uses the Video SDK.** Confirm that you are working with a Video SDK custom session flow for Linux, not the Meeting SDK. Session events should drive your UI and state, and meeting semantics should not. If you build on a wrapper platform, check that the JS/native bridge stays synchronized.

**Step 2: Gather what a join needs.** The runbook names three prerequisites:

- The Video SDK app credentials, meaning the SDK Key and Secret, are stored server-side.
- The session token is a JWT that your backend generates.
- The session fields `sessionName`, `userName` and role type are resolved before the join.

**Step 3: Compare your code with the expected sequence.** First initialize the SDK client or context and register event listeners. Next generate or fetch the session token from the backend. Then join the session and establish media streams. Finally, handle participant, media and control events while the session is active. Listeners are therefore in place before the token request and before the join.

**Step 4: Run the quick probes.** The runbook's three short tests confirm that:

- token issuance and the join flow succeed once, end-to-end;
- audio and video publish-subscribe operations complete with the callbacks you expect;
- leaving and rejoining works with no leaked listener or stream state.